Vim mode in Claude Code is turned on with the Editor mode setting in `/config`. It operates independently of the keybinding system. Vim mode handles input at the text input level, covering cursor movement, modes and motions. Keybindings handle actions at the component level, for example toggling todos or submitting a message. Most Ctrl+key shortcuts pass through vim mode and reach the keybinding system.